While testing her editor plugin against a pile of third-party servers, Ingrid found two oddities. One server returned its prompt list with no freshness value at all, and another sent a value of -1. Her Model Context Protocol (MCP) client crashed on the first and kept the second forever.

The MCP specification, version 2026-07-28, tells clients how to treat both cases of the `ttlMs` field, which gives in milliseconds how long a result stays fresh. When `ttlMs` is absent, clients should assume a default of `0`, meaning immediately stale, and rely on their own caching heuristics or on notifications. A missing value should only occur with older server versions. When `ttlMs` is negative, clients should ignore it and treat it as `0`; servers are required to send values `>= 0`. Ingrid normalizes both inputs to `0` before her freshness check.